A "Not yet supported" rejection can surprise a developer who tries to attach MCP credential references to an existing session in the Claude Managed Agents beta, because the SDK's update method lists a parameter for it. The presence of that parameter in the SDK does not mean that the API accepts it. Vaults can be attached at one moment only, when the session is created. The field in question is `vault_ids`, which is create-only, unlike `agent.tools` and `agent.mcp_servers`, which an idle session can change.